**Keeping the same MCP Inspector session token across launches**

Each time the MCP Inspector web backend starts, it creates a fresh random session token, so the value differs from one run to the next. To keep one fixed token instead, set the environment variable `MCP_INSPECTOR_API_TOKEN` before launching. Setups carried over from v1 may still export `MCP_PROXY_AUTH_TOKEN`. That deprecated name still supplies the token, but only if the newer variable is not set. When both are present, the value of `MCP_INSPECTOR_API_TOKEN` is the one used.